A run in `claude plugin eval` is one execution of a test case. Claude Code starts a fresh, isolated, non-interactive session with the plugin loaded and sends it the case's prompt. Claude works until it finishes or reaches the case's turn limit or time limit. Afterwards each grader, a pass/fail check, examines the final reply, the transcript, or a file Claude created, and returns its verdict.